A cartographer named Beatriz is building a map viewer with Claude Code and wants to share high-resolution scans. She wants to know how far to shrink them, because a scan that went through early in a session was refused later on, once she had attached many more.

The allowed size depends on how many images are in context. The API accepts up to 8000 pixels on the longest edge for a single image. When more than 20 images are in context, the limit is 3000 pixels. If Beatriz plans to attach more than 20 scans in one Claude Code conversation, she should resize each one to 3000 pixels or less on its longest edge before pasting. Cropping to the relevant region is another way to get under the limit.